# Decision guide: recovering from a Configuration error in Claude Code

Claude Code shows a Configuration error when it cannot parse `~/.claude.json`, the file in your home directory where `/config` stores the global config options. Do not confuse it with `~/.claude/settings.json`, whose invalid JSON is reported as a Settings Error instead.

Claude Code saves a copy of the unreadable file here:

```text
~/.claude/backups/.claude.json.corrupted.<timestamp>
```

## In an interactive session

Claude Code asks how to proceed. Choose according to your situation:

| Choice | When it fits |
| :- | :- |
| Exit and fix the file | You can find the syntax problem and want to keep the current contents |
| Restore a backup | You prefer an earlier copy; the option depends on Claude Code finding a usable backup |
| Reset to the default configuration | You don't need the old values and want to start clean |

## In a `claude -p` run

The default behavior is to exit. If a script built on `claude -p` stops for this reason, repair `~/.claude.json` before running it again.

## When the file is blank

A blank `~/.claude.json` with no backup available to restore is handled without any of the above: Claude Code starts with default settings.

## After you continue

Two commands cover the follow-up to a settings problem. `/status`, run inside Claude Code, shows which files are affected. `claude doctor`, run from the terminal, gives the details of each error and lists the settings entries that Claude Code rejected.